When a large job in Claude Managed Agents (beta) already has 64 threads working at the same moment, no further thread is created for it until one of them finishes. This behavior is the concurrency limit on a dynamic workflow run, the unit of work an agent starts to handle many pieces, such as hundreds of documents. A developer can't raise or lower it, because the server sets the limits on workflow runs. The figure describes today's behavior, and the API makes no promise that it stays at 64.